**Why the job title says "cursed spreadsheet"**

A toy company's designer typed "clean up this cursed spreadsheet of part numbers," and the team's Go dashboard then listed a background job with "cursed spreadsheet" in its title. The developer searches the codebase for whatever copied the phrase and finds nothing.

The model wrote the title. In Claude Managed Agents (beta), a workflow run is the execution of a program the agent wrote to run many agents. The `name` and `description` of the run, and of each phase (a named stage), are model-written text, so they can repeat words from your request. A run's `name` can also be one the server assigned, so not every title will echo the request.

The dashboard should treat these values as free text. They arrive on `workflow_run.created`, and the Go and C# SDKs spell them `Name` and `Description`, alongside `Phases`, `ID` and `Result`.